How many calls does it take to fetch every message of one claude.ai chat through the Claude Compliance API? One is enough, provided the request to Get chat messages (`GET /v1/compliance/apps/chats/{chat_id}/messages`) leaves out `limit`, because the endpoint then sends the complete set. For a very long chat, a Claude Enterprise integration can take the messages in pages instead by passing `limit`, `after_id` or `before_id`. The pagination fields in the response look like this:

```json
{
  "has_more": false,
  "first_id": "eyJtc2dfdXVpZCI6ICIwZjcwYjA2Ni0uLi4ifQ==",
  "last_id": "eyJtc2dfdXVpZCI6ICJhNGUwYjE3Mi0uLi4ifQ=="
}
```